**`sets an unattended limit of 60 minutes`**

This line in `remote-server.log`, under `~/.claude/remote/run/` on a Linux SSH host, reports success: the unattended time limit is in force for the device whose remote server wrote it. The limit caps how long the remote server and its Claude Code engines run with no Claude Desktop connection, and the 60 matches an `unattendedLimitMinutes` of 60 in `/etc/claude-desktop-ssh/settings.json`. Ignore the line if it predates your writing of that file. The limit requires Claude Desktop 6.6395.0 or later on each connecting device.